**Q: I'm new to this. If I use the theme-factory skill on my deck, is Claude supposed to ask me before it picks a look, or just decide?**

Claude is supposed to ask. Anthropic's theme-factory skill, in the anthropics/skills repository, gives Claude four steps for styling a slide deck or other artifact. First, display the file `theme-showcase.pdf` so that you can see all the available themes, without making any modifications to it. Second, ask which theme to apply to the deck. Third, wait for explicit confirmation of the chosen theme. Fourth, apply that theme's colors and fonts to the deck or artifact. Styling comes last in that sequence, after you have confirmed your selection.